Last month's traces for a board-game rules assistant are gone from the dashboard, and a new teammate can't open the recent ones. The developer drafts a message asking Anthropic to keep traces longer and grant access.

The message belongs with the monitoring vendor. In Claude Platform's OpenTelemetry tracing, the Claude API delivers its spans to the endpoint named in a destination. From delivery onward, the service that the team picked holds the data outside Anthropic, and that service's retention and access controls govern it. How long traces last and who can read them are therefore settings to adjust in that service. Spans from SDK tracing, which cover the client side, travel directly from the team's environment to its exporter. Who may view or edit the destination itself is a different matter: in a Claude Console organization, admins add and change destinations, and developers can view them.